**Confirmed rates and placeholders in the Claude for Manufacturing `onboarding` skill**

Under the `onboarding` skill of the Claude for Manufacturing plugin, each confirmed commercial rate carries the date and the name of the person who gave it. Claude is told to ask for that name unless it was already said, and never to infer it. A rate nobody knows goes into the rates file as a labelled placeholder with its assumption, and also onto the gaps list, the setup output that reports what is still missing. When the real value arrives, the rate becomes confirmed and drops off the gaps list.